How quickly does a postdoc who is excited about agentic coding tools get to the point of writing real software with them? That speed is "the big test" of an organization's AI adoption, according to a Garvan Institute professor interviewed for Anthropic's customer Q&A. An enterprise agreement alone does not settle it, he said, since teams also need support, the right guardrails and obstacles removed so that they can start executing as quickly as possible. The professor was Daniel MacArthur.